Handling one kind of in-stream Claude API error without swallowing the others takes an `if` and a bare `raise`. In the latest Python SDK, wrap the whole streaming block in `try`, test the error's type for an overload, and re-raise anything else. The exception class to catch is `anthropic.APIStatusError`, and the test is `e.type == "overloaded_error"`.

```python
client = anthropic.Anthropic()

try:
    with client.messages.stream(
        model="claude-opus-5-6",
        max_tokens=1024,
        messages=[{"role": "user", "content": "Write a short poem"}],
    ) as stream:
        for text in stream.text_stream:
            print(text, end="", flush=True)
except anthropic.APIStatusError as e:
    if e.type == "overloaded_error":
        print("\nAPI overloaded:", e.api_message)
    else:
        raise
```